**Which key should read the Compliance API Activity Feed?**

When a parent organization has linked organizations, a key for the parent and a key restricted to one linked organization get different results from `GET /v1/compliance/activities`. Two terms matter. A *copy* is an extra entry that the feed records for a linked organization when a sign-in, sign-out or certain security setting change applies to it. An *account-level activity* belongs to a member's account instead of one organization, and it has an `organization_id` of `null`.

**You want account-level activities.** Use the parent organization's key, because no other key returns them. The feed records them only for members whose email domain the parent organization has verified. The types are:

* `magic_link_login_succeeded` and `social_login_succeeded`
* `user_logged_out`
* `account_deleted`
* `trusted_device_enrolled`, `trusted_device_credential_rotated` and `trusted_device_revoked`
* `step_up_authentication_succeeded`, `step_up_authentication_failed` and `step_up_credential_enrolled`
* `claude_user_settings_updated`

**You want the sign-ins and sign-outs of one linked organization's members.** Use the key restricted to that organization. It returns copies of those events in place of the account-level activities. A trusted-device enrollment or an account deletion is not a copied type, so it will not appear this way.

**You want the original sign-in records.** Use the parent key and send no `organization_ids[]` filter. Filtering a parent key by organization does not turn it into a per-organization view of sign-ins, since a parent key never returns copies.

**Your organization has no parent organization.** Account-level activities are not delivered to it.

Whichever key you choose, consent events follow their own rule. `user_consent_recorded` and `user_consent_revoked` come back only when the activity has an `organization_id`, no matter when it was recorded.